**The acknowledgment letter in the dsar-response skill**

A Data Subject Access Request (DSAR) is a person's request to access, delete, port or correct the personal data that an organization holds about them. The dsar-response skill, part of the privacy-legal plugin in Anthropic's claude-for-legal GitHub repository, answers each one under a "two-letter rule". An acknowledgment letter goes out promptly, with a target of same-day to 3–5 days after receipt, and a substantive response letter follows by the statutory deadline. According to the skill, most regimes require or expect the separate acknowledgment, so one combined letter sent on day 45 is a process failure even if its substance is correct.

The acknowledgment template opens by confirming which kind of request arrived (access, deletion, portability or correction) and the date it was received. It restates the request in a single sentence. It then gives a target date for the substantive response, which falls no later than the regime's statutory deadline, or the internal SLA (the team's own response target) if that is tighter.

Two further statements cover time and cost. Should more time be needed, because the request is complex or the same person sent other requests at the same time, the requester will be told why before the initial deadline; where the regime allows an extension, the controlling provision is cited. The letter also says that no fee applies, or alternatively that a fee applies only if the regime permits it and the request is manifestly unfounded or excessive, again with the provision cited.

When identity verification is outstanding, the template asks for a specific step and adds: "This does not pause our deadline; we continue to work in parallel." That sentence follows the skill's "clock-start rule": the clock starts on receipt, not on completed verification, unless the applicable regime says otherwise, and any different trigger must be cited rather than assumed.